Every Friday, a property manager compiles the same roundup of repair requests for her building owners. She has an hour to spare for learning whether Claude could take over a chore like this without her starting it each time.

Anthropic and its partner Andela announced a webinar on that subject, titled "Scheduled tasks: hand Claude the work you repeat every week." It was scheduled for Dec 22, 2026, from 10:00 to 11:00 AM PT. The format is a 60-minute live session on having Claude run recurring work on a schedule, and live Q&A follows, so she could bring her own question. The featured speakers listed are Cory Hymel, Head of Research at Andela, and Ethan Abrams, Customer Success at Anthropic. According to Anthropic's description, attendees watch tasks being built live and leave knowing how to write their first one.